**Can I see when a subagent is waiting out a rate limit? I'm on the TypeScript Agent SDK and would like to show users why it has gone quiet.**

You can, on Agent SDK v0.3.214 or later. Check the Agent tool's `tool_progress` messages that aren't heartbeats (those without `heartbeat: true`). There, `subagent_type` names the kind of subagent running, for example `general-purpose`. A `subagent_retry` object appears while that subagent is backing off after an API error such as a rate limit or overload, and each retry attempt produces one message. Both fields share that version requirement. The object has this shape:

```typescript
subagent_retry?: {
  agent_id: string;
  attempt: number;
  max_retries: number;
  retry_delay_ms: number;
  error_status: number | null;
  error_category: string;
};
```